Once a Claude Messages API request has the wait tool, a running result, or a late result, it uses async tools, and every one of its fallback models must support them. A single unsupported entry in `fallbacks` is enough to fail the request. Swap such entries for supporting models or delete them, and send no `fallbacks` field when no model remains. The 400 error that signals this problem reads `uses async tools, which that model does not support`.